**Decision Guide: Which Convex Connector Tool Fits the Question?**

Claude's Convex connector has four tools: `start_convex_app`, `add_convex_to_existing_project`, `get_convex_scaling_guidance` and `get_runbook`. The questions below match a developer's situation to one of them.

**Is the app being started from the beginning?**
The matching tool is `start_convex_app`. It provides setup steps, recommendations for templates and a scaffold command.

**Does the project already exist, with Convex still to be added?**
That case belongs to `add_convex_to_existing_project`, whose name states its job.

**Is the question about scaling?**
Scaling questions go to `get_convex_scaling_guidance`. Its guidance spans six topics:

1. Indexes
2. Pagination
3. Realtime queries
4. Workflows
5. Storage
6. Multi-tenant architecture

A question about paging through results falls under pagination, and a question about designing one application for multiple tenants falls under multi-tenant architecture. Both are within this tool's coverage.

**Is the setup guide itself what is wanted?**
For that, `get_runbook` retrieves the Convex runbook. There are two ways to use it. A reader who wants the whole picture can get the complete setup guide, and a reader who needs only one part can get a specific section.

As a quick sorting rule, the first two tools are chosen by whether the project is new or existing, `get_convex_scaling_guidance` is chosen by topic, and `get_runbook` is chosen when the guide is to be read in full or in part.